After linking an AWS account to the organization it keeps for its own usage, a company may realize that its Claude user profiles belong in the organization that serves its end customers on the Claude API. Linking the account again to the correct organization won't work, because the Verification Portal rejects accounts and projects that another organization already holds. To move that Amazon Bedrock link, or a Google Cloud project's link, the company contacts its Anthropic account team.